Suppose an organization owner moves a Slack channel or workspace in Claude Tag (beta, Claude Enterprise only) onto a restricted runner pool. Terraform applies for that resource now fail, and they keep failing until `environment_id` names the pool. The cause is that an apply may neither change nor clear a restricted pool's ID. First applies and applies of `settings = {}` get no exemption. The failed apply saves nothing from that resource's changes, and the error code it reports is `runner_pool_restricted`.